**GitHub proxy push restrictions in Claude Code cloud sessions**

The GitHub proxy, the dedicated proxy for GitHub operations in Anthropic-hosted Claude Code cloud environments, enforces two push restrictions. It rejects branch deletions, and it rejects pushes of anything other than a branch, such as a tag. The proxy doesn't limit which branches a push can update. If you want to control that, set up branch protection rules or rulesets on GitHub.